**Q: How do I check whether my transferred scANVI labels are any good?**

The evaluation step in the scvi-tools skill's label transfer workflow (bio-research plugin, Anthropic's knowledge-work-plugins repository) relies on the prediction score, which is each query cell's highest prediction probability. It reports the mean score and counts cells scoring below 0.5 as low confidence. It then computes neighbors on the `X_scANVI` representation, runs UMAP and colors the plot by predicted cell type and prediction score.

```python
print(f"Mean prediction confidence: {adata_query.obs['prediction_score'].mean():.3f}")

low_conf = adata_query.obs['prediction_score'] < 0.5
print(f"Low confidence cells: {low_conf.sum()} ({low_conf.mean()*100:.1f}%)")

sc.pp.neighbors(adata_query, use_rep="X_scANVI")
sc.tl.umap(adata_query)
sc.pl.umap(adata_query, color=['predicted_cell_type', 'prediction_score'])
```

In this code, `sc` is scanpy and `adata_query` is the newly annotated data.